**Letting an orchestrator delegate to an agent you created**

For one agent to hand tasks to another in Claude Managed Agents (beta), first create the receiving agent in the usual way, with its model, toolset and system prompt. Then reference its ID from the delegating agent, known as the orchestrator. With the Python SDK, where `worker` is the receiving agent, the entry looks like this:

```python
"predefined_agents": [{"type": "agent", "id": worker.id}]
```

The entry belongs under `subagents` in the orchestrator's `multiagent` block, giving the path `subagents.predefined_agents`. An agent listed there acts as a worker, or a subagent in the terminology of the docs.